**`PowerShell(git push *)` alongside a Bash deny rule**

`PowerShell(git push *)` is an example of a scoped `PowerShell` permission rule in Claude Code. Adding such a rule to a settings file, for instance as a deny rule, keeps the preview PowerShell tool on when Bash is denied on Windows with Git Bash. The alternative is `CLAUDE_CODE_USE_POWERSHELL_TOOL=1`, set in the environment or a settings file:

```json
{
  "env": {
    "CLAUDE_CODE_USE_POWERSHELL_TOOL": "1"
  }
}
```

The Bash rule places no limits on what Claude runs in PowerShell.